`message_id` and `uuid` are two different identifiers on an `AssistantMessage`, the assistant response dataclass in the Python Agent SDK. `message_id` is the API message ID, and multiple messages from one turn share the same value. `uuid` is the unique identifier of the message within the session transcript. Both are typed `str | None` and default to `None`.

```python
if isinstance(message, AssistantMessage):
    print(message.message_id, message.uuid)
```